**Does a session store have to return identical bytes?**

No. A backend may hand transcript entries back with their object keys rearranged, as a Postgres `jsonb` column does, and still be a valid session store for the Claude Agent SDK. Stored entries are never compared byte for byte by the SDK. What matters is deep equality: the same keys and values, whatever the serialized text looks like. That requirement belongs to `load()` in the `SessionStore` contract, and it is the reason the Python example adapter `PostgresSessionStore` can keep its entries in `jsonb`.